A distributor who wants to offer GPL-covered object code from a designated place, whether free or for a price, may do so if the Corresponding Source (the source code needed to generate, install, run and modify the work) is equally accessible in the same way, through the same place, with no further charge. Nothing obliges the distributor to make recipients take the source code together with the object code. This option is subsection 6(d) of the GNU GPL v3.0, the license under which FFmpeg 7.0.2 is listed in THIRD_PARTY_NOTICES.md in the anthropics/skills repository on GitHub.